A game developer points the sandbox at a project folder with a very large number of asset files. The first start takes a long time, and she fears paying that cost at every start and stop.

On Windows (alpha), Anthropic Sandbox Runtime (srt) avoids the repeat by keeping write grants on `allowWrite` roots between sessions. A root is a directory listed in `filesystem.allowWrite`. Granting one means writing an access entry that Windows copies to every file below it, which takes time proportional to the tree, and as long again to take back.

So a root is granted the first time it is used. In later sessions `initialize()`, which starts the sandbox, reads just one access list per root, and `reset()`, which cleans up after a session, leaves the grant in place on disk.